**What does the Sprites plugin in the Claude marketplace actually do?**

Sprites is a plugin listed in the Claude marketplace under the tagline "Let Claude manage your Sprites." It works through an MCP server, the component that exposes a set of tools Claude can call. According to the listing, that server gives full access to create and manage all of your sprites, and the listing says it does so "in a safe way." A sprite, in the listing's definition, is a persistent Linux computer for running arbitrary code. The plugin's tools cover creating, listing and destroying sprites, along with checkpoints, execution, network policy and services. The marketplace page offers an "Add to Claude" button for the plugin.